Skipping a cleanup that would free only a little space protects the prompt cache, since any clearing of old tool uses or thinking on the Claude API is paid for with a cache write. Good context editing configurations therefore aim for rare, large clears. A high trigger keeps them infrequent, and a minimum size ensures that a too-small clear never runs. That minimum is set through `clear_at_least`.